**Which struct wraps which for a limited-network environment?**

*I found three environment types in the Rust crate for Claude Managed Agents and can't work out the nesting.*

Work from the inside out. `BetaLimitedNetworkParams` describes the limited networking, `BetaCloudConfigParams` receives it through `.networking(...)`, and `EnvironmentCreateParams` receives the cloud config through `.config(...)`. All three come from `anthropic::types::beta::environments`:

```rust
use anthropic::types::beta::environments::{
    BetaCloudConfigParams, BetaLimitedNetworkParams, EnvironmentCreateParams,
};

let network = BetaLimitedNetworkParams::new();
let params = EnvironmentCreateParams::new("my-dev-env")
    .config(BetaCloudConfigParams::new().networking(network));
let environment_id = client.beta().environments().create(params).await?.id;
```

The string passed to `EnvironmentCreateParams::new` is the environment's name. If the agent must reach particular hosts, name them in `.allowed_hosts([...])` on the network value. The create call is a beta method that sets its own header.